A procurement officer at a manufacturing company asks Claude in Cowork to check supplier websites, and finds that the desktop app won't open any pages for it, although a friend at another company says hers does this out of the box. Her company is on an Enterprise plan.

What her friend uses is Cowork's built-in browser, which lives in the desktop app and is controlled from **Organization settings > Capabilities**. It is on by default on Team plans. On Enterprise plans it is also on by default, unless the owner has turned it off, so the officer's first step is to ask her owner to check that page. If her organization had enabled HIPAA, availability would depend on what the Unified Claude Coverage for HIPAA customers article says.